**Q: Some of our agents are still pinned to Claude Sonnet 4.6 and Claude Opus 4.6. Among Google Cloud and Microsoft Foundry, where can those agents ask for a conversation summary on demand?**

Three of the four offerings work for them. Claude Sonnet 4.6, Claude Opus 4.6 and also Claude Opus 4.7 support on-demand compaction on:

- Claude Models on Google Cloud (Anthropic managed)
- Claude Models on Google Cloud (Google managed)
- Microsoft Foundry (hosted on Anthropic)

The exception is Microsoft Foundry (hosted on Azure), which lists none of those three models for the feature. On-demand compaction means sending the `compaction` parameter so that Claude returns a signed summary block rather than a reply. It is in beta on the Messages API, and requests need the `compact-2026-09-04` beta header.